Terraform 1.15 is the minimum version a contributor needs in order to check a change to the Anthropic Terraform provider for breaking behavior, and later versions also qualify. Go must be installed as well. These are the requirements for running tfcompat, the tool under `tools/tfcompat/` in anthropics/terraform-provider-anthropic that the `breaking-changes` CI job also runs on every pull request.